# Checklist: building the EFS storage bucket with your own tooling

Customer-owned storage on Amazon S3, part of the beta Enterprise Frontier Safeguards (EFS), needs three kinds of resource in your AWS account: a bucket, a KMS key, and IAM roles. A single CloudFormation or Terraform setup file produces all three. Teams using other tooling create each one themselves and match the file. This list covers the key, the bucket's settings, its inventory and its cleanup rules; the bucket policy, the roles and the expiry of Transcripts and Safety Case files must also match.

**KMS key**
- It is single-region, in the bucket's own account and region.
- Rotation is on.
- Your account administers it.
- The key policy names neither Anthropic nor the roles.

**Bucket**
- Versioning is on.
- Default encryption uses the KMS key, referenced by its key ARN, with S3 Bucket Key on.
- Public access is blocked.
- ACLs are off (`BucketOwnerEnforced`).
- S3 Object Lock is off.

**S3 Inventory**
- Daily reports cover `slab/` and `media/`, and Amazon S3 delivers them to `inventory/` in the same bucket.
- Two further reports cover those same prefixes under `safeguards-data/` and land in `safeguards-data/inventory/`.

**Cleanup lifecycle rules**
- Old versions under `slab/` and `media/` are deleted after 3 days.
- Incomplete multipart uploads are stopped after 7 days.
- Inventory reports expire after 14 days.
- Leftover delete markers are removed.